When every citation of a document comes back from the Claude Messages API with the document's entire text in `cited_text`, check how the content was packaged. `cited_text` is the citation field holding the cited passage, and it cannot be shorter than one text block. Full-text citations are the expected outcome of putting all the material into a single entry of the `content` array in a `search_result` block. Smaller entries allow narrower citations.